Not every workspace on Claude Platform accepts a customer's key. Attachment is possible in exactly two cases: the workspace uses Enterprise Frontier Safeguards (beta), or it is on **Standard data retention**, which lasts 30 days. An organization weighing zero data retention, known as ZDR, against customer-managed encryption keys (CMEK) needs to check each workspace against these two conditions.